The finance controller at an architecture firm has approved an AI rollout on one condition: the design studio cannot quietly use up money meant for the whole company. He also admits he has no idea yet what each department will really need.

Group spend limits fit that situation. Anthropic introduced them on April 9, 2026 among its controls for deploying Claude Cowork across an organization. From the admin console, an admin sets a budget for each team. The limits can be changed later, so the controller can start with estimates for the studio, accounting and project management, then adjust each figure as he learns what that team needs. Anthropic describes the goal as predictable costs that remain adjustable. The budgets are set per team and managed in the admin console.